**I copied a user profile response as the template for my create payload. Anything to strip out?** *It has `"enforcement_status": "unrestricted"`, which seemed like a sensible starting value for new customers.*

Remove `programs`, `enforcement_status` and `enforcement_actions`. On a Claude API user profile (the record for one end customer), Anthropic sets those three fields itself, so they don't belong in a `POST /v1/user_profiles` request.

`programs` gives the end customer's status in each Anthropic program that the API reports, such as the Cyber Verification Program; a new profile can show `"programs": {"cyber": null}`. Request attribution doesn't use it. `enforcement_status` and `enforcement_actions` describe restrictions or bans that Anthropic has open on the profile, so they are values you read rather than choose.